**`mcp-client-2026-11-21`, `mcp-client-2026-09-15`, `mcp-client-2025-11-20`: joined by "or"**

These three values are the MCP connector beta headers accepted when the Messages API calls a private Model Context Protocol (MCP) server through an MCP tunnel, which is in research preview on Claude Platform. They are alternatives. A request is expected to carry one of them and has no need for the full set. In the Python SDK, each line below is a sufficient `betas` argument to `client.beta.messages.create`:

```python
betas=["mcp-client-2026-11-21"]
betas=["mcp-client-2026-09-15"]
betas=["mcp-client-2025-11-20"]
```